**~/claude-science-work and ~/claude-science**

`~/claude-science-work` is the default results folder on a machine connected to Claude Science with remote control. Setup asks where to save results; pressing Enter accepts that path, or you can type a new folder that lies outside your data folders. A second folder, `~/claude-science`, holds reports and exports regardless of that choice. On Linux it also keeps copies of finished files.